**Minimum OpenSSF score for the Claude for Open Source Program?**

The threshold is an OpenSSF criticality score of 0.4 or above. It belongs to the category Anthropic labels critical infrastructure, and it applies to any repo you maintain, so a single repo at 0.4 or higher is enough to put you in that group. A score of exactly 0.4 meets the bar. Critical infrastructure is one of five categories of people invited to apply for the program's 6 months of free Claude Max 20x. A maintainer whose repos score lower might still fit another category, such as maintainers and library authors or community builders.